A staff engineer named Deshawn is about to let Claude coordinate a language port that will run across many sessions. He wants to know what the agent reads first and which rules hold when a shortcut looks tempting.

The `code-migration` skill in Anthropic's Claude Code Migration Kit tells Claude to read two files before acting: `[kit path]/README.md`, which defines the process, and `[kit path]/CLAUDE.md`, which defines the standing rules. `[kit path]` is a placeholder that Deshawn sets when he installs the skill.

The skill states that the standing rules override convenience, and it names four:

- Queues live on disk.
- Sign-off gates end workflows.
- The rulebook is read-only inside loops.
- Reviewers are adversarial and separate.

The rulebook is the file `migration/RULEBOOK.md`, which is drafted with the human during Step 1 of the kit's six-step process.